**I've been building Zoom Apps for a while, and my understanding is that seeing `runRenderingContext` in the supported API list means I can offer Layers features. Have I got that right?**

Yes, that matches the guidance in the zoom-apps-sdk skill of the partner-built Zoom plugin for Claude (anthropics/knowledge-work-plugins). When the `supportedApis` list returned by `zoomSdk.getSupportedJsApis()` includes `'runRenderingContext'`, the Layers API is available. That API is the one behind the `inImmersive` context (a full-screen custom layout) and the `inCamera` context (an overlay on the user's camera feed). The skill's running-contexts guide gates its Layers button on exactly this test:

```javascript
const { supportedApis } = await zoomSdk.getSupportedJsApis();

if (supportedApis.includes('runRenderingContext')) {
  // Layers API is available
  showLayersButton();
}
```

Without that name in the list, the button stays hidden.